Before merging a change, Chen pastes the preview of a Terraform run into a chat channel that hundreds of coworkers read. A teammate points out that the full instructions for their support agent are visible in it. Chen asks what else such output exposes.

With the Anthropic Terraform provider, both Terraform state and plan output contain the configuration in plain text. State is Terraform's record of what it manages, and a plan is its preview of changes. The provider's docs name what is included: system prompts, tool schemas, memory content, and inline skill files.

Anyone who can read the state or a plan can read those items, so both need protection as sensitive data. The provider's docs point to HashiCorp's "Manage sensitive data" page at developer.hashicorp.com/terraform/language/manage-sensitive-data for how to protect them. Chen stops posting plans to the open channel.